**One transient failure can stall a voice pipeline**

A single transient failure is enough to halt a video pipeline that clones a voice, runs text-to-speech, generates silent video and then lipsyncs it, since every step depends on its own API call. The QuickDesign skill's voice-continuity reference names this multi-step orchestration risk as one reason to avoid the chain. What it recommends for a consistent voice across segments takes one parameter on one call: `audio_urls` in Seedance 2.0 R2V (reference-to-video).